**General and industry sources in lead-finder's web research**

Web research in the lead-finder skill of Anthropic's Small Business plugin draws on two layers of material when Apollo is not connected. The first layer is general. Industry association member directories lead it, and the skill describes them as usually the single best source. Alongside them are state and county business registries and license lookups, chamber of commerce member lists and LinkedIn company search. Review platforms are used after filtering by category and geography, and local news is read for expansions, openings and awards.

The second layer depends on the industry being targeted. A healthcare search goes to state provider directories, practice association lists and facility licensing records. Restaurants and retailers are found in health inspection databases, delivery platform listings, and mall and district directories. Professional services firms appear in bar and CPA association directories and on industry award lists.

Working through both layers can still yield few companies. When the customer profile is genuinely narrow, the skill tells Claude to report the true number. Its example is a profile for which only 12 companies exist: Claude delivers those 12 and says that this is the case. The skill's words are "A short honest list is fine." Padding with poor fits in order to hit a number destroys the ranking, and the skill regards that ranking as the entire value of the deliverable.